Addresses copied from a mail program often carry a label, as in `On-call Team <alerts@example.com>`. Remove that label before you configure risk detection emails for self-hosted Claude Managed Agents, and keep just `alerts@example.com`. Display names aren't allowed on either side of the message. That applies to the address the emails come from, set in `mail.from` (`CMA_MAIL__FROM`), and to each address that gets the alerts, listed in `mail.recipients` (`CMA_MAIL__RECIPIENTS`).